**Where the Claude API is supported**

The Claude API is Anthropic's programming interface for calling Claude from software. A developer planning to build on it often asks early on whether it can be used from the place where they work. Anthropic supports using the Claude API in a number of locations. That statement does not promise support everywhere, so a specific country or region should be confirmed and not assumed.

Anthropic's website is the place to check for updates on supported locations. An answer recalled from an earlier visit, or repeated by a colleague, may not reflect the latest update, so the website is the reference to consult when the question comes up.

Location is one of several practical questions about the Claude API, and the Claude Help Center treats the neighboring ones in separate articles:

- Getting access: "How can I access the Claude API?"
- Billing: "How will I be billed for Claude API use?"
- Payment: "How do I pay for my Claude API usage?"
- Getting help: "Where can I go for Claude API support and assistance?"
- API keys in Claude Code: "Manage API key environment variables in Claude Code"